A test engineer at a game studio, Lucia, is reviewing a colleague's wrapper around the Claude API's beta organization endpoints. The wrapper lets callers express the compliance configuration's on-or-off state as `true`, `"on"` or `"off"`, and she wants to check those against what the API defines.

None of them matches the defined shapes. The Claude API's beta Compliance Settings define `BetaComplianceSettingsStateParam` as one of two objects, each with a `type` field. `BetaComplianceSettingsStateEnabledParam` has `type: "enabled"`:

```json
{ "type": "enabled" }
```

`BetaComplianceSettingsStateDisabledParam` has `type: "disabled"`:

```json
{ "type": "disabled" }
```

Lucia asks her colleague to make the wrapper build one of these two objects, with the string spelled exactly `"enabled"` or `"disabled"`. She then writes one test for each variant, which covers both forms that `BetaComplianceSettingsStateParam` can take.